`docker compose run --rm setup` re-runs the setup component, which is the step that rotates the tunnel token in a programmatic-access Docker Compose deployment of Claude Platform MCP tunnels (research preview). Prepare for it by incrementing `--token-version` in the `setup` service command, setting the Workload Identity Federation identifiers and minting a fresh OIDC JWT. Afterward, export the new token and bring cloudflared up with it:

```bash
docker compose run --rm setup

export TUNNEL_TOKEN=$(sudo cat data/tunnel-token)
docker compose up -d cloudflared
```